**Code Mode stays off after being allowed with the sandbox**

Users of Claude Desktop on third-party (3P) may find Code Mode unavailable even though their administrator allowed it in sandboxed sessions. Code Mode is the experimental Claude Code feature in which Claude calls its tools from scripts that it writes.

Folder limits and limits on built-in tools explain this. On devices that take their configuration from an MDM profile, another managed source or a bootstrap server, a set `allowedWorkspaceFolders`, a tool removed from Code sessions through `disabledBuiltinTools`, or an `"ask"` value in `builtinToolPolicy` each keeps the feature off. Setting `codeModeWithSandboxEnabled` to `true` (version 19.39161.0 or later) changes none of those.